**I handle error events in my Claude API stream already. Am I fully covered, or are there other ways streaming breaks?**

Two more failure paths exist beyond error events, the errors the API sends inside a running stream. First, the request can fail before streaming begins. You then get the ordinary SDK errors, catchable by error code, HTTP status or connection failure, such as `anthropic.EnforcedSpendLimitReachedError`, `anthropic.RateLimitError` and `anthropic.APIConnectionError` in the latest Python SDK.

Second, the connection can drop in mid-stream. No error event is delivered in that case, and your connection branch, `anthropic.APIConnectionError` in Python, might not catch what gets raised. Look up the SDK error types for your language to find what does catch it.